The 3-statement-model skill in Anthropic's financial-services repository includes a sign convention reference for the cash flow statement. In cash flow from operations (CFO), depreciation and amortization (D&A) and stock-based compensation (SBC) are positive add-backs, an increase in accounts receivable is negative as a use of cash, and an increase in accounts payable is positive as a source of cash. In cash flow from investing (CFI), capital expenditure (CapEx) is negative. In cash flow from financing (CFF), debt issuance is positive, while debt repayments and dividends are negative.